An Enterprise user who opens Claude's side panel in Chrome and finds the classic version should contact their admin. Two things have to be enabled for the organization by an owner or admin: Cowork in the cloud and Claude in Chrome. With both on, the panel runs as a Claude Cowork session. Team, Ultra, and Max subscribers get the Cowork version of the Claude in Chrome side panel without that step, and Pro subscribers get it when the rollout reaches them.